**Q: How can I keep a Claude Managed Agents agent from browsing anywhere except a handful of documentation sites?**

Put the sites in `allowed_domains` on the toolset `configs` entry for the web tools, `web_search` and `web_fetch`. For the opposite policy, where only certain sites are shut out, the same entry takes `blocked_domains`.

A second setting can also affect the result. If the session's environment uses `limited` networking, that environment's `allowed_hosts` applies to `web_search` and `web_fetch` as well. When a site that you permitted on the toolset still can't be reached in such an environment, look at `allowed_hosts` next. Managed Agents is in beta, under the `managed-agents-2026-04-01` header that the SDK sets for you on agent, environment and session calls.